Some contract deviations are worth recording but not worth negotiating capital: purely stylistic differences and terms the team's playbook explicitly tolerates. These are rated 🟢 Low. Others miss the standard position yet stay within the fallback range, and they deserve a first-round push but can be conceded when nothing else remains open. These are rated 🟡 Medium. The definitions belong to the severity calibration in vendor-agreement-review, which Anthropic ships in the commercial-legal plugin of the anthropics/claude-for-legal repository.